A recruiting platform's backend holds no open connections. It does its work when an HTTP notification says that the interview-scheduling agent has paused, and then it checks what the agent needs. After the team let the agent keep working during calendar lookups, some lookups were never served.

That change was async tools in Claude Managed Agents, turned on when the session is created. With them, a session stays `running` while any other work can continue, so the `session.status_idled` webhook might never fire for a call that waits on the client. A backend that listens for nothing else can miss the call entirely.

There are two ways to close the gap. The backend can keep an event stream open for the session, or it can also list the events of sessions whose status is `running`. Either way, it acts on each tool-use event according to its `evaluated_permission` value.